**I'm new to Claude and can't find the switch that enables image understanding. Do I need to turn it on for the Messages API? And separately for Managed Agents?**

There's no switch to find. Vision, meaning Claude's ability to interpret images you send it, is always on in the Messages API, and it is always on in Claude Managed Agents too. You use it simply by sending an image.

One related setting can trip you up. An organization admin can turn off **Allow images and PDFs by URL** on the Capabilities page of the Claude Console. It is on by default and affects only `url` sources, so base64-encoded and `file_id` images keep working. That setting exists only on the Claude API, Claude Platform on AWS, and Claude Models on Google Cloud (Anthropic managed).